Student grades, assessment results and screening data "all exist in separate places, making it nearly impossible to get a complete view of how students are performing." This account of fragmented data, offered as one of the biggest challenges facing school districts, appears in Anthropic's case study on the K-12 company Panorama. The speaker is John Kennedy, the former founder and CEO of Mesa, a company that Panorama acquired in 2023.